Six steps take an email thread from a user's request to a logged activity on a HubSpot deal: identify intent, gather context, resolve contact and deal, execute, approval gate, and report. In that order the approval gate is numbered fifth, after execute and before the report. This sequence structures the happy-path example for logging email in crm-autopilot, a skill in the small-business plugin that Anthropic publishes in the anthropics/knowledge-work-plugins repository.